A marketing manager at a hotel group is about to hand a brochure draft to Claude for checking and wants to know what shape the feedback will take before forwarding it to her team. The brand-review skill in the marketing plugin of Anthropic's knowledge-work-plugins repository, run with `/brand-review`, tells Claude to present its review in four parts. Summary gives the overall assessment along with the main strengths and improvements. Detailed Findings is a table of issues, each with a location, severity and suggestion. Revised Sections shows before/after text for the top 3-5 highest-severity issues. Legal/Compliance Flags lists any legal or compliance concerns separately, with recommended actions. The plugin is designed primarily for Cowork, Anthropic's agentic desktop application, and also works in Claude Code.